**An intern was put in the wrong Claude Enterprise group by mistake. How do I undo that in Python without locking him out of claude.ai's org?**

Remove him from the group only, and he stays a member of his organization. With Anthropic's Python SDK and an Enterprise Admin API key carrying `write:rbac_groups`:

```python
client = anthropic.Anthropic()

removed_member = client.beta.organization.rbac_groups.members.remove(
    "user_01AbCdEfGhIjKlMnOpQrSt", rbac_group_id="rbac_group_01UvWxYzAbCdEfGhIjKlMn"
)
```

Mind the argument order. `members.remove` takes the user ID positionally and the group as `rbac_group_id=`, whereas `members.add` and `members.list` take the group ID first. The response contains `rbac_group_id`, `user_id` and `type: "rbac_group_member_deleted"`.

You'll get a 404 if he isn't in that group, and a 400 if it's a `scim` group, whose membership your identity provider manages.